**Q: First time reviewing a member's plugin request in Claude. What are the steps, and why can't I click Approve?**

Go to **Requests** in **Organization settings** and open the request to see what the member submitted. Select **Approve** or **Deny**. After approving, you choose the plugin's availability: **Not available**, **Available to install**, **Installed by default**, or **Required**. After denying, you enter a reason for the member.

**Approve** can't be selected in three situations, all tied to the request's security scan: the scan is still pending, it failed, or it couldn't run. Reviewing is available on Team and Enterprise plans to Owners and Primary Owners, and on Enterprise also to members whose custom role includes managing the organization's libraries. Nobody can review their own request.